Two weeks into a field sales job, Tomasz is about to book his first client trip. He does not know what his employer's rules say about travel or how expenses are handled, and general advice would not help, because he needs his own company's answer.

If his company uses the UKG Anywhere plugin for Claude, the relevant piece is `search-documents-skill`, shown as Search Documents. It answers questions about the user's own company policies, procedures and workplace guidance in UKG, and the answers come from the company's policies and published documents. Travel and expenses are among its topics. So are leave and PTO (paid time off) rules, benefits, holidays, onboarding and IT how-to, so Tomasz can use the same skill for his other new-hire questions, such as which holidays the company observes.